`autoModeClassifierModel` is a Claude Desktop setting for third-party (3P) deployments that chooses the model for Auto mode's built-in safety check in Code and Cowork. It was added in v5.11492.0 (2026-11-12). Actions that the provider reviews itself don't use this setting, and when it is unset, Claude Code chooses the model. The same release changed how Code treats a related environment variable: a device's `CLAUDE_CODE_AUTO_MODE_MODEL` no longer counted there.